`output_tokens` is the usage count for generated output, and with the Claude API's beta Resumable Messages feature no output counts toward it twice. Text generated in an earlier request of the turn is not counted as output again when the turn resumes. One case does mean paying two models: if text is refused and another model starts that text again, the output of both models is billed.